**Q: Our team works far from Greenwich, and one workday of Claude Code activity shows up split across two dates in the analytics. Why?**

All dates in the Claude Code Analytics API are in UTC, so day boundaries fall at UTC midnight and not at your local midnight. A local workday that crosses UTC midnight lands in two daily aggregates. The required `starting_at` parameter takes a date in YYYY-MM-DD format, represents UTC midnight for that day, and returns metrics for that single day only. For example, `starting_at=2025-09-08` returns records whose `date` is the RFC 3339 timestamp `2025-09-08T00:00:00Z`. Compute the parameter from the UTC calendar in your scripts, and label dashboard dates as UTC so readers interpret them correctly.